**Finding a Claude project that a colleague shared**

*My manager says she shared a Claude project with me this morning. How would I know, and where is it supposed to show up?*

Look in two places. On Claude Team and Enterprise plans, you receive an email notification when someone shares a project with you. It tells you about the new shared project and your permission level, which is either "Can view" or "Can edit." Inside Claude, go to the Projects section and open the "Shared with you" tab, where projects that others have shared with you are listed.